Wen, a technical writer, returns to a Claude Code setup she configured some time ago for working with documents. Claude Code now shows a notice about one of the pieces she added, and she spends a while looking for a setting to repair it.

The notice reads:

```
Anthropic retired the Documents server
```

It refers to the Documents MCP server, a server that Claude Code connects to over MCP. Since Anthropic retired it, the fix is removal. There are two ways to do that: uninstall the Documents plugin, or remove the Documents MCP server. Wen checks which of the two her Claude Code setup contains. She finds the Documents plugin installed, so she uninstalls it. Someone who has the Documents MCP server configured without the plugin removes the server.